**Q: We run some workloads on Amazon Bedrock and others on Microsoft Foundry. My understanding is that Claude Fable 5.2 is offered on both. Is that right?**

Yes, both are on Anthropic's list. Claude Fable 5.2 is available on five platforms: the Claude API, Claude Platform on AWS, Amazon Bedrock, Google Cloud, and Microsoft Foundry. Claude Platform on AWS and Amazon Bedrock appear as separate entries. One difference affects your mix of platforms: using computer use with Claude Fable 5.2 requires switching to the `computer_toolset_20260801` toolset, and Amazon Bedrock doesn't need that toolset.